**Decision Guide: What to Do With a Zoom Team Chat JID**

The partner-built Zoom plugin for Claude, found in the anthropics/knowledge-work-plugins repository, includes a team-chat skill with a quick guide to JID formats. The questions below apply that guide's tips to choices a developer meets while building on Zoom Team Chat.

**Does the value refer to a person or to a bot?**
It may be either. According to the plugin's guide, a JID is the identifier for users and for bots in Team Chat contexts, so the same handling tips cover both.

**Should the JID be tidied or rewritten before it is saved?**
No. The guide says of JIDs, "Store them exactly as received." The value the integration saves should match the value it was given.

**Can the application rely on what a JID looks like?**
The guide recommends treating JIDs as opaque identifiers, which means using each one as a single whole value and reading nothing into its contents.

**Is it ever acceptable to split a JID into parts?**
That depends on one check: whether Zoom explicitly documents the format that is needed.

- If Zoom has explicitly documented that format, the guide's exception applies, and its advice against parsing does not stand in the way.
- If Zoom has not, the guide advises leaving the structure unparsed.

A developer who notices what seems to be a pattern across several JIDs, but finds no explicit Zoom documentation of it, falls under the second case and should keep handling each JID as an opaque value.